A report that used to cover several Claude organizations would cover just one if its old key were swapped for a key freshly made in claude.ai. The older Admin API key retains the reach it had across all organizations, while new claude.ai keys are limited to the organization that creates them. You can restore the coverage with one key per organization. For a single key instead, the parent organization must include a Claude Enterprise organization and be enrolled in Centralized Management.